# Two 404 errors in Eligibility Lists, compared

The Claude API's beta User Profiles area has three Eligibility Lists operations under `/v1/user_profiles/eligibility_lists`: List Eligibility Lists, Get Eligibility List and Download Eligibility List. All three use GET, and calling them is limited to platforms that Anthropic has approved for this. An eligibility list has versions, each identified by an ID and associated with a file.

Two error codes are defined for Eligibility Lists. They share HTTP status 404, so the status alone does not tell them apart, and the `error_code` value has to be read.

| | Retired file | Unknown version |
|---|---|---|
| `error_code` | `eligibility_list_file_retired` | `eligibility_list_not_found` |
| HTTP status | 404 | 404 |
| Meaning | The version's file has been retired | No version of an eligibility list that the organization can read has this ID |
| Details object | `BetaEligibilityListFileRetiredErrorDetails` | `BetaEligibilityListNotFoundErrorDetails` |

The two codes are about different things. With `eligibility_list_file_retired`, the subject is the file of a version, and the remedy is spelled out: list the versions again and download the newest.

With `eligibility_list_not_found`, the subject is the ID. The meaning is bounded by the organization's access, since the code says that the ID matches none of the versions the organization can read.

Each details object carries an `error_code` field with the same string as its error.